**Which Documentation to Trust for Zoom's React Native Video SDK**

The partner-built Zoom plugin in the GitHub repository anthropics/knowledge-work-plugins is a Claude plugin for planning, building and debugging Zoom integrations. Its React Native Video SDK skill includes a troubleshooting page titled "Deprecated and Contradictions". That page lists six known inconsistencies and risks, says they were observed from crawled docs/reference pages and local package analysis, and pairs each with a recommended action. Three of the six concern what a developer should rely on when materials disagree or cannot be reached.

The first is a naming mismatch. Some samples and docs write `username`, while current typed wrappers often write `userName`. The page's action is to normalize to the exact type definitions of the wrapper version that is installed. Because the wrappers use `userName` often, not always, the installed types settle the spelling.

A second case involves the package README, whose join example contains a duplicated `videoOptions` block. Where a README snippet and the typed API references are inconsistent, the page advises trusting the typed API references.

The third concerns the quickstart. Verifying it directly over the network can fail in environments with restricted DNS or network access. The page recommends treating the local package together with the crawled docs/reference as the baseline, then verifying the quickstart when the network is available.

Across these three cases, the installed type definitions outrank samples, the typed references outrank inconsistent README snippets, and local material serves as the working baseline until remote verification becomes possible.